**Q: Total beginner here. What's in the intro part of Claude Academy's "How AI works" collection?**

The opening part of the "How AI works" collection is called "Learning the basics," and it contains three items. "What happens when you talk to AI?" is a video about the moment after you send a message, when the AI appears to be "thinking," and it walks through what is going on under the hood. "Can you trust what AI tells you?" takes up whether a confident, well-organized answer deserves your trust. "What does AI know about me?" looks at what an AI actually knows when you give it details you wouldn't broadcast.